Claude Code used through Microsoft Foundry falls outside HIPAA readiness, the Anthropic arrangement for handling protected health information (PHI). PHI therefore has to stay out of those Claude Code sessions. This is not the only gap in coverage: HIPAA readiness has further exclusions, which Anthropic lists as what HIPAA readiness does not cover, and they should be reviewed before any PHI is sent.